Two different failures of a Claude skill (a SKILL.md file of custom instructions) point to two different repairs. A skill that fails to activate needs a broader description with more use cases. A skill that produces inconsistent results needs more specific instructions and validation steps. Triggering and execution should be tested apart from each other, with a library of test cases for normal usage, edge cases and out-of-scope requests. This debugging method is Anthropic's recommendation in "How to create Skills: Key steps, limitations, and examples."